**I'm adapting the Stop hook for our self-hosted Claude Code runners. If it blocks Claude from stopping, what keeps it from blocking again and again?**

A re-entry guard handles that. When Claude Code invokes the `Stop` hook again after a block, it sets `stop_hook_active` to `true` in the JSON payload on stdin. The reference script for self-hosted environments (public beta on Team and Enterprise plans), `stop-hook-nudge.sh`, checks for that first and exits, so Claude is nudged to commit and push only once per turn:

```sh
in=$(cat)
case "$in" in *'"stop_hook_active":true'*) exit 0 ;; esac
```

The string match depends on the harness emitting compact JSON, with no space after the colon. If you need a check that tolerates whitespace, use jq instead of the `case` pattern.